Building a cart and setting up mailboxes are both tasks that the Claude marketplace listing for the GoDaddy plugin describes, and five tools are named for them. On the mailbox side, the names are `check_mailbox_eligibility` and `create_mailbox`. For carts, which are paid for on GoDaddy.com, the plugin has `create_cart`, `get_cart` and `update_cart`.